**Seeing the approach before any file is renamed**

A general counsel named Oren likes the idea of having his audit folder reorganized, but he wants to see how the documents will be grouped and named before the work begins. His first thought was to test on a handful of files and inspect the outcome.

Claude Cowork in the Claude desktop app offers a more direct route. To review Claude's approach before it carries out a task, ask Claude in the prompt to share its plan and wait for your OK. Oren adds one line to the end of his request:

```
Share your plan first and wait for my OK before you start.
```

The instruction belongs in the prompt itself, next to the audit scope and the renaming and grouping requests. Oren reads the plan, asks for changes if he has any, and then gives his OK.